**A longer time limit for background shell commands**

*Q: Background shell commands in my Agent SDK sessions run out of time before they finish. Can I give them longer without also changing how long foreground commands get?*

Set the `BASH_DEFAULT_BACKGROUND_TIMEOUT_MS` environment variable. Claude Code 2.1.336, dated December 3, 2026, added it to lengthen the default time limit of background shell commands in Agent SDK sessions and in cloud sessions. Foreground timeouts were left alone, so a command running in the foreground keeps the limit it had. Those two session types, Agent SDK and cloud, are the ones the variable was introduced for, which means your Agent SDK case is covered as long as the Claude Code version is 2.1.336 or later.